"How much of our efficiency code do we have to port?" asked the lead developer of a genealogy service. Her team's hand-written agent traces family trees through public archives over many steps, and over time it had collected its own routines for keeping long runs efficient.

In Claude Managed Agents, that kind of work belongs to the harness, the pre-built layer that runs Claude as an autonomous agent in managed infrastructure. The harness supports built-in prompt caching, compaction and other performance optimizations aimed at high-quality, efficient agent outputs. These come with the product, alongside the agent loop, tool execution and runtime that the team would also stop building.

The product is in beta. A team that wants to keep fine-grained control over a custom agent loop would use the Messages API instead, which gives direct model prompting access.